# Forum thread: "409 when I re-create my Notion credential"

*Topic: Claude Managed Agents vaults, environment-variable credentials*

**Question.** My agent calls an API that reads the key from a JSON field, and the service keeps rejecting it. My credential is header-only, so I tried creating it again with body injection turned on and the same `secret_name`, `NOTION_API_KEY`. The vault answers 409. What am I missing?

**Answer.** The 409 means the name is taken. Within one vault, no two active environment-variable credentials may share a `secret_name`, just as no two active MCP credentials may share an `mcp_server_url`. Your first credential is still active, so the second one collides with it.

You do not need a second one. `injection_location`, the setting that decides whether the secret is substituted into request headers, the request body or both, can be changed on the credential you already have. Update it with:

```json
{ "injection_location": { "body": true } }
```

On update the fields merge individually, so `header` keeps its current value. A running session picks up the change on its next operation.

**Follow-up.** Could I rename the variable the same way?

**Answer.** No. `secret_name` is immutable. To use a different name, archive the credential and create a new one.

**Follow-up.** And if I ever want a fresh credential under the old name?

**Answer.** Archive the old one first. Archiving releases the key, after which a replacement can claim `NOTION_API_KEY` without a 409. It also purges the stored secret, so have the value ready to submit again.